**Claude Code says "No available ports for OAuth redirect" when I log in to an MCP server. Has the remote server run out of ports?**

The problem is on your machine, not on the remote server. During an OAuth sign-in to a remote MCP server, Claude Code starts a local listener to receive the sign-in callback, and `No available ports for OAuth redirect` means it couldn't bind a local port for that listener. Something is preventing it from listening on `127.0.0.1`, for example security software or a sandbox policy that denies local listeners.

Check whether either of those blocks processes from listening on `127.0.0.1`, and allow Claude Code to bind a local port. Then start the sign-in again, for example by selecting the server in `/mcp`.